Anthropic's review can run for several weeks, and that period is useful for work on the program requirements, which can be slow to meet for a company that intends to use Enterprise Frontier Safeguards (EFS), a beta program. An email from Anthropic delivers the decision. Until it arrives, a company that applied through a software vendor's link finds the expected timing, open questions and items to retry on the EFS application's page in the Verification Portal.